**Status code or headers: which do I inspect first when a Compliance API project delete fails?**

Start with the `x-should-retry` header. When the Delete project endpoint returns anything other than 200 for a project in the new projects experience, `x-should-retry: false` settles the matter: do not repeat the call. The retry rules are applied in order, the first match wins, and this header is the first rule. A 503 or a 429 that carries it therefore gets no retry, although those statuses are normally repeated. Only when the response lacks `x-should-retry: false` do the status rules apply: backoff for a 5xx response, and a wait of at least `retry-after` seconds for a 429. The endpoint is available only to Claude Enterprise organizations.